`az ad sp create` is the last of three commands that register the Claude API audience in a Microsoft Entra tenant. It creates the service principal so that the audience resolves. The two before it create the app registration, then set its identifier URI and request v2.0 access tokens.

```bash
APP_ID=$(az ad app create --display-name claude-api-federation --query appId -o tsv)

az ad app update --id "$APP_ID" \
  --identifier-uris "api://$APP_ID" \
  --set api.requestedAccessTokenVersion=2

az ad sp create --id "$APP_ID"
```

The URI takes the `api://<APP_ID>` form because Entra restricts `https://` identifier URIs to your tenant's verified domains, so most tenants cannot register `https://api.anthropic.com`.